Messages API results on Claude Platform can trail the real state of a customer-managed encryption key. An error may persist for a few minutes past a fix, and success may continue for as long as 1 hour past a breakage. A passing request therefore means either that the key works or that it stopped less than an hour ago. To settle which, repeat the request one hour after receiving `external_key.failed`, the failure event in organization webhooks (beta).